**Exercise: name the Claude Tag error code from its message**

The Claude Tag API is in beta for Claude Enterprise organizations and requires the header `anthropic-beta: experimental-claude-tag-2026-10-21`. Each message below arrives with status `400`, and braces mark a part that varies. A Bundle holds instructions, repositories, plugins, credentials and domain entries. Decide which `error.details.error_code` belongs to each message.

Message 1:

```text
bundle_id: the on-call bundle is edited in claude.ai
```

Message 2:

```text
bundle_id: the bundle has an attachment this API doesn't support editing; its {plugins or credentials} are edited in claude.ai
```

Message 3:

```text
this API stores no {credential or domain} for an organization that may use customer-managed encryption keys
```

Message 4:

```text
an entry names nothing that Claude's GitHub App reaches in a GitHub organization connected in claude.ai; `details.repositories` lists each one
```

**Answers**

1. The code is `bundle_on_call`. The Bundle is part of the organization's on-call setup, and claude.ai is the place to change it.
2. The code is `bundle_attachment_not_supported`. Its other message says that the bundle is edited in claude.ai and gives examples of such attachments: the organization, an environment, a member's account, a project, a member's one-to-one chat with Claude, or an Enterprise Grid as a whole.
3. The code is `cmek_not_ruled_out`, and the words "may use" identify it. With "uses" in that position, the code would be `cmek_operation_unsupported`. The same swap separates the two codes' other message, which for `cmek_operation_unsupported` reads "{field}: entries cannot be added through this API for an organization that uses customer-managed encryption keys".
4. The code is `repository_not_available`. It is a repository error, and a repository entry that the request adds is what triggers it.